A woman who runs a small candle shop spends her Sunday evenings flipping between sales numbers, customer reviews and rival websites, and she still starts the week unsure what to work on. She wants one read that pulls it together.

The marketing-monday skill does that job. It belongs to Anthropic's Small Business plugin, published in the anthropics/knowledge-work-plugins repository on GitHub. It delivers a weekly growth briefing as one merged page covering four things: whether the growth engine is working, what customers are saying in public and in private, what competitors actually changed, and the three growth actions worth taking this week. To get it in Claude Code, she installs the plugin:

```bash
claude plugin marketplace add anthropics/knowledge-work-plugins
claude plugin install small-business@knowledge-work-plugins
```